**Q: A colleague told me LiteLLM is Anthropic's official tool for tracking Claude Code spend on cloud providers. True?**

No. LiteLLM is an open-source project with no affiliation to Anthropic, and it has not been audited for security. Several large enterprises have reported using it, which may be where the impression came from.

LiteLLM is one example of the LLM gateway approach: you route all Claude Code traffic through a proxy, and the proxy tracks spend per key. That is one of three ways to attribute costs per user on Amazon Bedrock, Google Cloud's Agent Platform, and Microsoft Foundry. The other two are OpenTelemetry export and a self-hosted Claude apps gateway.